**WAM already ships with Windows, so I thought brokered sign-in for Claude Desktop on 3P needs no device prep. True?**

Only partly. Web Account Manager (WAM), the Windows identity broker, is built into the operating system, but it needs a work account to present. For that, the PC has to be in one of three states: Entra joined, Entra hybrid joined, or Entra registered. A second requirement applies if your Conditional Access policies demand a compliant device. In that case the PC must also be marked compliant in Intune, or be hybrid joined, according to what your policy requires. Check both points before you roll out brokered Entra sign-in in Claude Desktop on 3P.